A freelance consultant has two clients this month. One has no reporting at all, and the other has an existing analytics project in Rill that needs changes. She asks whether one agent setup can handle both jobs. The Rill plugin in the Claude marketplace is described as doing so: its listing says it gives an agent deep knowledge of Rill's resource types, so the agent can build and iterate on Rill projects from scratch or modify existing ones. The types it names are models, metrics views, canvas dashboards, explore dashboards, connectors and themes. Rill projects are made of YAML and SQL resources, and these six types are what the listing says the plugin teaches the agent. For the second client, the skills load automatically once she works on the Rill project files.